"Create with Claude" is one of two ways to make a scheduled task in Claude Cowork. Click "Scheduled" in the left sidebar, click "New task" in the upper right, and choose "Create with Claude." A new task opens, auto-filled with a prompt asking Claude to create a scheduled task. Claude may ask multiple choice questions. When it has the information it needs, it outputs the task's name, the schedule it will follow, and what it does. Click "Schedule" to confirm, and the task is added to the **Scheduled tasks** page.